# Decision guide: you already pay for Claude Max and have received a gift

What a Claude gift subscription does for a Max subscriber comes down to two questions, which are best answered in order.

**Question 1: Where is your subscription billed?**

- *Through the iOS App Store or Google Play Store.* You can't redeem the gift yet. While a subscription from either store is active, you have to wait for it to end. The gift won't expire during that wait, and it becomes redeemable once the mobile subscription is over. Redemption then takes place on the web, since gifts can't be redeemed in the mobile app.
- *On the web.* Continue to the second question.

**Question 2: How does the gift's tier compare with your Max tier?**

- *The gift is a lower tier.* Its value is converted to account credit, and that credit is applied to your future invoices automatically.
- *The gift is the same Max tier.* Your Max subscription is extended.
- *The gift is a higher Max tier.* Your Max subscription is upgraded.

**Two cases side by side**

Daniel subscribes to Max on the web and receives a Pro gift. Pro is a lower tier than Max, so redeeming it produces account credit, which goes toward his coming invoices without any further action from him.

Mei has an active Claude subscription through the Google Play Store and also receives a gift. For her the first question settles the matter for now: she keeps the gift until her Google Play subscription ends and then redeems it on the web.